More than 5,000 sessions in one project can be enough for a deletion request to be turned down. When that happens to a project in claude.ai's new projects experience, none of its content is removed, unlike a 429 or a 503 with no error code, which can follow a partial delete. Claude Enterprise organizations receive the refusal as 409 Conflict from the Compliance API's Delete project endpoint.